Querying all of a company's customer data, preparing for meetings and running agents that carry out work are the three jobs that one Claude Marketplace plugin names as its purpose. That plugin is Cora. Its listing invites users to "Connect Cora and bring your entire customer operation into Claude," so that these customer-facing tasks can be done from within Claude.